**Q: In long Claude Code sessions, earlier details seem to vanish once the conversation gets summarized. Can I save them first?**

The PreCompact hook exists for this. Claude Code compacts the conversation context to free up space by summarizing older parts, and some details get lost. PreCompact runs your command before that happens. Anthropic suggests using it to back up the full transcript, save important decisions or code snippets, or log session milestones. Its matcher can be `"auto"` or `"manual"`, distinguishing automatic from user-triggered compaction. This example backs up the transcript before automatic compaction:

```json
{
  "hooks": {
    "PreCompact": [
      {
        "matcher": "auto",
        "hooks": [
          {
            "type": "command",
            "command": "/path/to/backup-transcript.sh"
          }
        ]
      }
    ]
  }
}
```